# Lookup table: what to send to a Managed Agents async tools session in each state

Use this table for a Claude Managed Agents session created with async tools, where scripts that the agent starts can keep tool calls open. `requires_action` is the stop reason of an idle that waits on the client.

| State | Request | Outcome |
|---|---|---|
| `requires_action` | `user.message`, optionally followed by a `system.message` | Accepted; except after some stops, open calls are neither answered nor canceled |
| `requires_action` | `user.define_outcome` | 400 |
| `requires_action` | `user.message` and `user.interrupt` together | 400 |
| At the budget | `user.message` | 400 |
| At the budget | Allowing a call | The call still runs |
| `running` but quiet | `user.message` or `user.interrupt` | Can be needed to move on |

**After an accepted message.** The reply may land before or after the open calls end, or wait for a script's output. It may never come as an `agent.message`, since text in a response that also starts or waits for a script might have no such event. Asking for a report makes one more likely.

**When it goes quiet.** Only an idle reports a refusal, and that idle might never arrive. Read `session.error` events, and test every idle, `requires_action` ones included, for `stop_details.type` equal to `refusal`.

**At the budget.** New calls don't run, but open scripts and their open calls can continue, so the list cost can pass the cap. The server ends a script that calls again after its first budget error, and scripts it had paused over a lot of unread output. Raise or remove the budget before any open call on their thread gets a result to save them, which means before answering a call that waits on you. If only MCP Tasks run on a thread, they are canceled and their scripts end. A `budget` can be set only at session creation.